To save setup time, a travel-itinerary startup plans to reuse an older Google Cloud project for its new per-customer Claude traffic. A colleague remembers that Anthropic once granted that project a special arrangement, but nobody recalls the details.

That memory is a reason to pause. Sending user profile IDs, which identify each end customer's traffic, to Claude Models on Google Cloud (Google managed) or Amazon Bedrock requires linking the project or AWS account to the Anthropic organization that creates the user profiles. Linking can end access that Anthropic gave earlier, with a data retention exemption as one example. The startup also has no way to unlink the project on its own.

For any account or project that already has access of its own, the order is fixed: ask the Anthropic account team first, and start the link only afterward.